Claude's memory is set apart by who decides what to keep: with memory, Claude decides what is worth holding on to from one chat to the next. The alternative puts that decision with the user, who manages context personally in a folder of files that Claude can open. Both approaches carry context across chats, and they differ in whether Claude or the user selects the contents.